**Noticing when settings change in the middle of a session**

Marcus administers an engineering agent used by several teams. Twice now its behavior shifted partway through a session because someone edited a configuration file, and he found out only afterwards. He has been comparing file copies by hand and would prefer to record such edits as they happen, or stop them.

The agent runs on the Claude Agent SDK for TypeScript, where a hook is code that runs when a particular event occurs. Version 0.2.49 added the `ConfigChange` hook event, which fires when configuration files change during a session. It enables enterprise security auditing and optional blocking of settings changes.

Marcus can have a developer attach a hook to `ConfigChange` that logs each change. Blocking is optional, so the team can begin with logging alone and block changes later if needed.